**Getting a tally of outcomes for a Claude batch**

*Can I see how many requests in a Message Batch passed or failed without reading the results file?*

Yes, the Message Batch object has a `request_counts` object for this. In the Claude Message Batches API it gives the number of requests still being processed, plus a count for each of the four result types. The fields are `processing`, `succeeded`, `errored`, `canceled` and `expired`. For a freshly created batch of two requests it looks like this:

```json
"request_counts": {
  "processing": 2,
  "succeeded": 0,
  "errored": 0,
  "canceled": 0,
  "expired": 0
}
```

You get the object by retrieving the batch. With the Python SDK:

```python
client = anthropic.Anthropic()

message_batch = client.messages.batches.retrieve("msgbatch_01HkcTjaV5uDC8jWR4ZsDV8d")
print(message_batch.request_counts)
```